An application that must tell Claude Code's worktree-resume failures apart can avoid parsing error strings. A git worktree is the separate checkout a session ran in, and a refused resume into it yields a coded value in the stream-json `result` message. The value `worktree_resume_refused` covers both `cannot resume into worktree` and `The worktree binding is kept`, while `worktree_unverified` covers `could not verify worktree`. Results from versions earlier than v2.1.274 lack the field that holds these values, `startup_failure_reason`.